**Getting `Cmd+f` and tmux copy mode back in Claude Code**

*Since Claude Code went fullscreen on me, `Cmd+f` and tmux copy mode don't behave normally. How do I get the old display back?*

Set `CLAUDE_CODE_DISABLE_ALTERNATE_SCREEN` to `1`. Claude Code then drops fullscreen rendering and uses the classic main-screen renderer, which leaves the conversation in your terminal's native scrollback. `Cmd+f` and tmux copy mode work there as usual. Running `/tui default` makes the same switch.

```bash
export CLAUDE_CODE_DISABLE_ALTERNATE_SCREEN=1
claude
```

The variable wins over both `CLAUDE_CODE_NO_FLICKER` and the `tui` setting. One exception remains: background sessions that you open from agent view always use fullscreen rendering, and this variable does not apply to them.